From a terminal, Hana wants to create an agent for her nonprofit's grant tracking. She holds AWS credentials in environment variables and has started writing her own request-signing script.

curl can do the signing. The example for Create Agent in the Claude Managed Agents beta on Amazon Bedrock authenticates with AWS SigV4, using three options:

```bash
curl https://bedrock.$AWS_REGION.amazonaws.com/anthropic/v1/agents \
    -H 'Content-Type: application/json' \
    -H 'anthropic-version: 2026-10-21' \
    -H 'anthropic-beta: managed-agents-2026-04-01' \
    --aws-sigv4 "aws:amz:$AWS_REGION:bedrock" \
    --user "$AWS_ACCESS_KEY_ID:$AWS_SECRET_ACCESS_KEY" \
    -H "x-amz-security-token: $AWS_SESSION_TOKEN" \
    -d '{
          "execution_identity": {
            "role_arn": "arn:aws:iam::111122223333:role/ExampleAgentRole",
            "type": "aws_role"
          },
          "model": "us.anthropic.claude-sonnet-5-5",
          "name": "My First Agent"
        }'
```

`--aws-sigv4` names her Region and `bedrock`, `--user` carries the access key ID and secret access key joined by a colon, and the `x-amz-security-token` header carries the session token. Hana must be signed in as an IAM role, since only such a caller can create an agent.